Before involving any developers, Ingrid wants quick proof that her company's proxy can reach Claude models. She is rolling it out as an LLM gateway for Claude Code, and the first step is a minimal request.

It needs a key that the gateway accepts (administrative, test, or developer) and a Claude model name that the gateway routes. If the gateway has no separate admin credential, she issues herself a developer key first. In Bash or Zsh, with her own URL and values substituted:

```bash
curl -sS -w '\n%{http_code}\n' -X POST "https://llm-gateway.example.com/v1/messages" \
  -H "Authorization: Bearer <gateway-key>" \
  -H "anthropic-version: 2023-06-01" \
  -H "content-type: application/json" \
  -d '{"model": "claude-sonnet-4-6", "max_tokens": 1, "messages": [{"role": "user", "content": "."}]}'
```

One success covers one name. Ingrid repeats the request for each model name that Claude Code will request, including its background model.